**Our refactoring agent in Claude Managed Agents should work purely on the repo, with no searching or fetching pages. Do I configure that on the session?**

Tools are set on the agent object, so put it in the `tools` array of `client.beta.agents.create()`. Include the agent toolset, `agent_toolset_20260401`, and disable its two web tools by name. In TypeScript:

```ts
const agent = await client.beta.agents.create({
  name: "Refactoring Agent",
  model: "claude-opus-5-6",
  system: "You refactor code in the attached repository.",
  tools: [{
    type: "agent_toolset_20260401",
    default_config: { permission_policy: { type: "auto" } },
    configs: [
      { name: "web_fetch", enabled: false },
      { name: "web_search", enabled: false },
    ],
  }],
});
```

Both `configs` entries are needed, because `web_fetch` and `web_search` are listed separately. Sessions then reference this agent by ID. A session can override `tools` for itself only, but a permanent rule like yours fits the agent.